**The response has `"input_transformations": []`. Good news or a missing feature?**

Good news. On the Claude API, a request that carries the beta header `anthropic-beta: thinking-binding-controls-2026-08-01` gets an `input_transformations` array in the response, beside `usage`, as long as the model supports thinking. The array reports what happened to the thinking blocks you sent back in the history. An empty array means two things at once: the API dropped no thinking block, and it let no invalid block through to Claude.

An empty array only covers the blocks that were actually checked. If your history held no thinking blocks, for instance because your code strips them out, the array is empty too and says nothing about whether your code keeps the conversation intact.